Scrolling through her evaluation results, Chloe notices that the AI model scoring her real estate listing drafts gave two similar listings noticeably different marks. She considers deleting the whole setup and going back to judging drafts by feel.

Her setup is a model grader, an AI model that evaluates another output through an additional API call. Claude Academy's course on Claude with Google Cloud's Vertex AI acknowledges the weakness: model graders can be somewhat capricious and might benefit from better guidance. They still provide a starting point for objective evaluation, one that can be iterated on and improved. Chloe can keep the grader and revise its grading prompt, checking that it includes a clear role, the original task, the draft to evaluate and specific output format requirements, and that it requests strengths, weaknesses and reasoning with the score.